**Worked example: resolving group plugin access on Claude Enterprise**

An Enterprise organization distributes a plugin through a GitHub-synced marketplace. Its org-wide installation preference is "Available to install." Group A has the override "Not available," and Group B has "Installed by default."

The resolution order is group setting, org-wide setting, marketplace default. Groups without an override inherit the org-wide value.

| Member | Groups | Result |
|---|---|---|
| Ana | None with an override | Available to install |
| Ben | A | Not available |
| Chloe | A and B | Installed by default |

Chloe's case follows the rule for overlapping groups: the most permissive setting wins, ranked Required > Installed by default > Available to install > Not available. Group A therefore doesn't block her.

This outcome is intended. Groups exist here to enable access for teams that need a tool, and they are not a security boundary. Group spend limits work differently, applying the highest or lowest group value according to the "When members have more than one limit" setting (previously "Member limit from groups"). A hard block on a plugin needs the reverse layout: org-wide "Not available," with access granted only to the groups that should have it.

Now suppose Group A is deleted from the identity provider. Its overrides disappear from every plugin. Ben falls back to the org-wide "Available to install," while Chloe keeps Group B's setting.

Finally, a re-sync removes the plugin from the marketplace. Group B's override is kept, and it applies again if a plugin with the same name is later added to that marketplace. GitLab-connected marketplaces (GitLab support is in beta) preserve overrides the same way.